Adjectives in a demand letter reveal that the sender has a thin record, while a product, a URL, a mark and a date state concrete facts. For that reason a general accusation like "You have been infringing our rights" loses to the specific "You sold product X on [URL] bearing the mark [Y] on [date]". The comparison comes from the conduct-gathering step of send mode in the `cease-desist` skill, which belongs to the ip-legal plugin of Anthropic's claude-for-legal repository.